"We're shipping a new feature next sprint. Is it okay privacy-wise?" A product manager types roughly that and expects a verdict.

Under Step 1 of the use-case-triage skill, in the privacy-legal plugin of Anthropic's claude-for-legal repository, Claude is told to ask questions before classifying a vague activity. The skill states that "New feature" and "data processing activity" are not enough to triage accurately. The questions cover:

- which data and which categories are collected or processed;
- who the data subjects are: customers, employees or third parties;
- the purpose and the problem being solved;
- whether the data is newly collected or existing data repurposed;
- whether a third-party vendor is involved, new or existing;
- whether automated decision-making is involved and its output affects anyone;
- whether deployment is internal only, customer-facing or public.

The manager gets a classification after supplying those specifics.